One hour, or 3,600 seconds, is the longest validity you can give the JSON Web Token that Claude Tag signs for an `oauth2_jwt_bearer` Bundle credential, and 1 second is the shortest. That integer goes in `jwt_lifetime_seconds`. A separate cap of 4,096 bytes applies individually to `scope`, `subject`, `audience`, `issuer` and `token_endpoint`. Both limits are enforced by the Claude Tag API (beta, Claude Enterprise organizations only) through a `400` that has no error code.